**Q: A colleague told me every demand letter should be marked "without prejudice" to be safe. Does the litigation-legal intake skill treat it that way?**

No, it treats the marking as a case-by-case question. According to the demand-intake skill in Anthropic's claude-for-legal repository, settlement communications need a "without prejudice" or "without prejudice save as to costs" marking, while assertions of claim often don't. The skill also notes that jurisdiction matters, and its instruction is to ask if unsure. Marking is one of the items covered in the "Posture for this matter" step at the start of the intake, so it is settled for each matter and is not taken from a practice-level default.